**Resuming a session when the device doesn't go straight to Amazon Bedrock**

Some devices running Claude Desktop don't send their requests straight to Amazon Bedrock. In an SSH remote session on such a device, the slash menu has no `/resume` entry. The user can still resume a session by working on the host instead of in the app: open a terminal on the host and run this command.

```bash
claude --resume
```